Claude 4.7 is the earliest model generation that can use Claude API version `2026-10-21` on Amazon Bedrock. Calls there to a model numbered 4.6 or lower keep the API version they use today. For SDK users that means staying on the installed SDK version; for code that sets the API version directly, it means continuing to send the same version. To bring those calls to `2026-10-21`, switch them to a Claude 4.7 or later model first, and change the API version after that.